`POST /v1/files` is the Upload endpoint of the Claude Platform Files API. It adds a file to the account, and Claude Managed Agents can use uploaded files as session resources. The SDK equivalent sits in the beta namespace and takes the file as its `file` argument, shown here in TypeScript-style syntax:

```ts
client.beta.files.upload({ file })
```

An uploaded file appears in the results of a List request made without the `scope_id` filter.